Bytes or characters: the unit of the default 10,000 cutoff on connector-file entries depends on which Compliance API content you fetch. These entries start with a `[Text from file ...]` line and hold connector text that Claude, in some organizations, passed through a file. Chat messages count characters and use `tool_result_max_chars`. Remote session transcripts, available to Claude Enterprise organizations, count bytes, and you get more of each entry by passing `-1` for `tool_result_max_bytes`.